`client.beta.agents.create` and `client.beta.sessions.create` are the two calls of the minimal Claude Managed Agents flow in the Ruby SDK, and they run in that order. The first produces a reusable, versioned agent, the object on which `model`, `system_` and `tools` are set. The second starts a session that points to the agent and, through `environment_id:`, to an environment created earlier. In production the agent is created during setup and its ID is stored, so the first call stays out of the request path.

```ruby
agent = client.beta.agents.create(
  name: "Coding Assistant",
  model: :"claude-opus-5-6",
  system_: "You are a helpful coding assistant.",
  tools: [{
    type: "agent_toolset_20260401",
    default_config: {permission_policy: {type: "auto"}},
    configs: [
      {name: "web_fetch", enabled: false},
      {name: "web_search", enabled: false}
    ]
  }]
)

session = client.beta.sessions.create(
  agent: {type: "agent", id: agent.id, version: agent.version},
  environment_id: environment.id
)
```